How does a bike-share support bot's infrastructure team swap the encryption key on an Amazon S3 bucket it has already registered and activated with Anthropic? The team built the IAM roles with its own tooling, no workspace uses the bucket yet, and simply flipping the bucket's default key would get the attach refused.

Customer-owned storage for Enterprise Frontier Safeguards (beta) has a five-step route for self-built roles:

1. Delete the External Storage.
2. Allow every role except `media-erasure` to use the new key, including where the `transcripts` and `review` write conditions name it.
3. Let Amazon S3 call `kms:GenerateDataKey` in the new key's policy, so S3 Inventory can deliver daily reports.
4. Set default encryption to the new key by its key ARN; the key must meet the own-tooling requirements.
5. Register the bucket again and activate it.

Setups from Anthropic's CloudFormation template or Terraform file have no supported way to change keys.